After a new workspace is created on Claude Platform, some people have access at once and others do not. Organization admins are already Workspace Admins there. Organization billing members already have Workspace Billing access, which is never handed out by manual assignment. An organization user or developer has to be added to that workspace explicitly. These rules are known as role inheritance.